**Why does the Telegram plugin for Claude Code need access control at all? It's my bot, so surely only I can talk to it.**

Creating the bot doesn't make it private. A Telegram bot is publicly addressable: anyone who finds its username can send it a direct message (DM). The Telegram plugin, published in the anthropics/claude-plugins-official repository, runs an MCP server that logs in as the bot and forwards incoming messages to your Claude Code session. Without a gate, a stranger's DM would flow straight into that assistant session. The plugin's access model exists to decide who gets through. By default it uses pairing, where an unknown sender receives a code and their message is dropped until you approve them.